A developer at a small logistics company has one Claude agent that handles everything, and she wants a specialist helper that only checks shipping addresses. She would rather define that helper in her TypeScript code, next to the rest of her application.

The TypeScript Agent SDK (`@anthropic-ai/claude-agent-sdk`) has a type for this: `AgentDefinition`, the configuration of a subagent defined programmatically. Two fields are required. `description` says in natural language when to use the agent, and `prompt` is the agent's system prompt.

```typescript
const addressChecker: AgentDefinition = {
  description: "Use when a shipping address needs to be checked for errors",
  prompt: "You check postal addresses and report missing or inconsistent parts."
};
```

Every other field, including `tools`, `model`, `skills` and `maxTurns`, is optional, so this two-field object is already a complete definition.